Building a dashboard, producing a sales or financial forecast, and prototyping a web app are complex jobs, while keeping a calendar in order is a simple administrative one. Anthropic lists all of them as work that one product can help with: Claude Duet, its standalone proactive agent for work. The company gave these examples on December 10, 2026, when the agent left research preview.